**Q: Our remote hire lives in a different state from our head office. The claude-for-legal hiring-review skill will go by the head office's state, correct?**

No. Step 1 of the hiring-review skill, in Anthropic's employment-legal plugin, asks where the person will work: "Not where HQ is — where *they* are." For a remote worker, the skill says the home state or country governs, so your hire's own state is the one Claude is told to check.

Hybrid arrangements are less settled. According to the skill, the relevant jurisdiction is usually the worker's home state, but Claude is also told to check the offer letter's choice-of-law clause, the term naming which jurisdiction's law applies. The skill cautions that such a clause may or may not hold up.